Hermoso SEO & AI Search is a Claude marketplace plugin whose listing names several writing and research tasks. It can write llms.txt and structured data for a website, and it can research keywords. It can also write briefs and blog posts. Publishing carries a condition: the plugin publishes the briefs and posts only after the user has approved them.